A contractor is estimating repairs for a house with three nearly identical bedrooms, a hallway that she entered incorrectly, and a garage that the homeowner has just dropped from the job. She wants to know whether an assistant has ways to copy, fix and set aside spaces in her estimate.

The Verisk XactRestore plugin connects Claude to Verisk's XactRestore and includes five tools for the rooms and areas of an estimate:

- SearchEstimateGroupsRoomsAreas
- CreateEstimateRoomOrArea
- UpdateEstimateRoomOrArea
- DuplicateEstimateRoomOrArea
- ArchiveEstimateRoomsOrAreas

By name, DuplicateEstimateRoomOrArea fits the repeated bedrooms, UpdateEstimateRoomOrArea fits the hallway, and ArchiveEstimateRoomsOrAreas fits the garage. She works by describing what needs to be done, and the plugin's Claude marketplace listing says that contractors stay in control of every change.